`filterByDateRange(data, dateField, startDate, endDate)` is the date helper in the build-dashboard skill, in the data plugin of Anthropic's anthropics/knowledge-work-plugins repository. It converts values with `new Date()` and removes rows earlier than the start date or later than the end date. A row equal to a boundary value stays, and an empty bound is ignored. The matching markup has two `<input type="date">` fields, `filter-date-start` and `filter-date-end`, each calling `dashboard.applyFilters()` on change.

```javascript
function filterByDateRange(data, dateField, startDate, endDate) {
    return data.filter(row => {
        const rowDate = new Date(row[dateField]);
        if (startDate && rowDate < new Date(startDate)) return false;
        if (endDate && rowDate > new Date(endDate)) return false;
        return true;
    });
}
```